**Memory version: one snapshot per mutation**

"Memory version" is the Claude Managed Agents (beta) term for the record left by a single change in a memory store, the workspace-scoped persistent memory that survives across sessions. Every mutation yields one such snapshot, and snapshots are immutable. Their IDs carry the prefix `memver_`, which sets them apart from the `mem_` IDs of the memories themselves. Each one has an `operation` field with one of three values: `created`, `modified` or `deleted`. They are served under `/v1/memory_stores/{memory_store_id}/memory_versions` with the `agent-memory-2026-07-22` beta header.